Over months in the standalone Claude Science app, a fisheries researcher named Solveig built up a set of websites her analyses were permitted to reach. Her institute has now moved to Claude Science in Claude, and her admin, who is reviewing network access for the organization, has no idea which sites the scientists relied on. Solveig's first thought is to rediscover them one at a time as she needs them.

A quicker path exists. Members moving from the standalone app can send their admin their list of allowed websites, and the admin can add those sites for the organization. Solveig passes her list along, and the admin adds the entries. The timing suits the admin too, because most organization settings from the app don't carry over, and network access is one of the items admins should review when setting up Claude Science.